# validate_json

`validate_json` is a Python helper function used in code-based grading, an evaluation technique that checks the syntax of code generated through the Claude API. It takes the output text, strips it, and passes it to `json.loads` inside a `try` block. The function returns 10 when the text parses as JSON, and it returns 0 when `json.JSONDecodeError` is raised.

```python
import json

def validate_json(text):
    try:
        json.loads(text.strip())
        return 10
    except json.JSONDecodeError:
        return 0
```